An authorization for a specific model and an exemption covering a specific program are two approvals that some Claude customers need. The exemption is a data retention exemption, and it has to cover the Cyber Verification Program for the program to be used. The authorization comes from Anthropic and permits a model that requires data retention, whose requests otherwise fail. Both requirements apply to organizations working under Legacy ZDR, where ZDR stands for Zero Data Retention.